One switch can halt Activity Feed recording, make Access Transparency events temporarily unreadable for an enrolled organization, stop local session transcript capture in a Claude Enterprise organization, and block Admin API reads of plugins, connectors, and connector requests under `read:compliance_org_data`. All four follow from disabling Anthropic's Compliance API, and whatever activity or transcript content goes uncaptured meanwhile is lost for good. The switch is the one that enabled the API in the first place, the toggle labeled **Compliance API**. Claude Console organizations with Enterprise Frontier Safeguards have no self-service way to flip it off.